**Q: My Zoom app already reads meetings over the REST API with `meeting:read`. I assume that also covers RTMS?**

It doesn't, going by the partner-built Zoom plugin for Claude. Its guide "Retrieve Meeting Details and Subscribe to Events" lists separate authorization requirements for each integration pattern. For the REST API, either of two OAuth scopes works: `meeting:read:admin` or `meeting:read`. RTMS, Zoom's real-time media connection used by transcription and recording bots, has a narrower requirement. It needs the `meeting:read:admin` scope and also an RTMS-enabled account. An app that holds only `meeting:read` meets the guide's REST API requirement but not the RTMS one.